**What a spend cap counts**

Spend caps in Claude for Government, which limit how much one organization can spend from its billing account in a 5-hour or 7-day window, count only usage on self-managed seat tiers. Usage on Anthropic-managed seat tiers is not counted against a cap. The reason is that the seat price covers that usage, so it is not drawn from the account balance.